A nightly reporting bot is being shut down, and Olu, who maintains infrastructure code in Go, needs to check its service account's entry in an Anthropic workspace and then detach it. He has both IDs and must decide which one to pass.

The Anthropic Go SDK expects the service account ID. `Get`, `Update` and `Remove` on `client.Organization.Workspaces.ServiceAccounts` take `serviceAccountID string` positionally, not the workspace ID. They send GET, POST and DELETE respectively to /v1/organizations/workspaces/{workspace_id}/service_accounts/{service_account_id}. The last argument is `anthropic.OrganizationWorkspaceServiceAccountGetParams`, `anthropic.OrganizationWorkspaceServiceAccountUpdateParams` or `anthropic.OrganizationWorkspaceServiceAccountRemoveParams`, matching the method. `Get` and `Update` return `*anthropic.ServiceAccountWorkspaceMember`, and `Remove` returns `*anthropic.OrganizationWorkspaceServiceAccountRemoveResponse`.

```go
var query anthropic.OrganizationWorkspaceServiceAccountGetParams // populate before calling
entry, err := client.Organization.Workspaces.ServiceAccounts.Get(ctx, serviceAccountID, query)

var body anthropic.OrganizationWorkspaceServiceAccountRemoveParams // populate before calling
removed, err := client.Organization.Workspaces.ServiceAccounts.Remove(ctx, serviceAccountID, body)
```